**Q: We care about quality, speed and spend for our Claude app. I was thinking of blending them into one weighted eval score so there's a single number to watch. Good idea?**

Keep them apart. Latency, cost and output tokens are side-channel metrics: measurements taken alongside the quality grade. Record the ones you chose on every case, whichever method grades quality, be it a programmatic check, a pairwise judge, a rubric or a human. Then report them as separate columns next to the quality score rather than folding them into it. In a blended number, a gain in speed could mask a drop in quality; separate columns show which one moved.